A developer building a furniture configurator already gets validated JSON responses from Claude through structured outputs. Now she wants Claude to call an `add_to_cart` function, and she plans to write separate cleanup code for arguments that arrive with the wrong type.

Strict tool use on Claude Platform fits this need. When a tool definition carries `strict: true`, the API compiles that tool's `input_schema`, the JSON Schema describing its parameters, into a grammar. That compilation runs through the same pipeline that structured outputs uses. When the stop reason is `tool_use`, her function receives correctly typed arguments.

```python
client = anthropic.Anthropic()
response = client.messages.create(
    model="claude-opus-5-6",
    max_tokens=1024,
    messages=[{"role": "user", "content": "Add two oak chairs to my cart"}],
    tools=[{
        "name": "add_to_cart",
        "strict": True,
        "input_schema": {
            "type": "object",
            "properties": {
                "item": {"type": "string"},
                "quantity": {"type": "integer"},
            },
            "required": ["item", "quantity"],
            "additionalProperties": False,
        },
    }],
)
```

The example uses the Python SDK.